A redeclaration error in a Zoom Mail plugin, an app that runs in the Zoom Mail tab, can come from writing `let zoomSdk`. The way around it in the Zoom plugin for Claude's Zoom Mail reference is to pick another variable name, as in `let sdk = window.zoomSdk;`, and make SDK calls through `sdk`. The clash happens because the Zoom Apps SDK has already defined `window.zoomSdk` at global scope.